A ticket-resale marketplace keeps hitting throughput ceilings on concert release days. To gain headroom, an engineer split traffic between Claude Fable 5 and Claude Fable 5.1, and the ceiling did not move.

That split cannot help, because Claude Fable 5.1 and Claude Fable 5 share one rate-limit pool. Requests to either model draw on the same allowance.

Claude Fable 5.2 (`claude-fable-5-2`) has its own rate limit, separate from that shared pool. Traffic moved to it stops counting against the limit of the two older models. The engineer's internal throttle should therefore track two budgets, one for `claude-fable-5-2` and one covering `claude-fable-5-1` and `claude-fable-5` together.

Priority Tier is not an option for the spikes. Claude Fable 5.2 has no Priority Tier, and Claude Fable 5.1 has none either. Fable 5.2 also brings breaking API changes, so test before moving traffic.